Every Friday, Ingrid, a finance analyst at a logistics firm, asks an admin to read her the cost of Claude in Slack, then pastes it into a spreadsheet to guess where spending is heading.

The Analytics dashboard on claude.ai has a Claude Tag section that replaces this routine. At `claude.ai/analytics/claude-tag`, Ingrid picks a period and sees total spend, projected spend, spend by channel, and spend by kind of work. She needs permission to view the Analytics dashboard; anyone who has that permission can open the Claude Tag section.

The page is read-only and offers no controls. If the trend suggests that a channel needs a cap, an admin sets it on the separate usage page, `claude.ai/admin-settings/usage/claude-tag`, which isn't available to organizations that bill through a reseller.